A QA engineer, Hal, keeps typing "two tests still fail, keep going" to Claude Code after every attempt. He'd like something else to read the results, point out what's missing, and recognize when the job is finished.

The `/goal` command in Claude Code does that with an evaluator, a separate model that checks a completion condition after each turn and returns a verdict with a short reason:

```text
/goal all tests in test/auth pass and the lint step is clean
```

When the verdict is "not yet met", Claude keeps working and takes the reason as guidance for the next turn, which replaces Hal's nudging. When the verdict is "met", Claude Code clears the goal and records the outcome in the transcript. That record says either that the goal was achieved or that it ended at a limit written into its condition.